The platform group at a freight-quote portal already runs its own OpenID Connect (OIDC) provider and would rather not store a static secret for login with Claude accounts. Signing in with Claude, in beta, lets a confidential client use a client assertion instead. This is a short-lived JWT that an identity provider issues to the back end, proving that a request to `auth.claude.com` comes from the app. On the app's **Client authentication** tab in the Claude Console, the group selects an **Identity provider**, the issuer that signs the back end's tokens, such as AWS, Google Cloud, or Kubernetes. To add one, they click **Register a new issuer**, fill it in, and click **Register**. Their own OIDC provider works as a federation issuer on one condition: it must let them set the JWT's audience.